"The model can't do this" is a premature verdict when an eval of a Claude-powered app shows no effect from a memory store, tool or similar mechanism that the score depends on. The same flat result appears if the mechanism never took effect in the run. During `/claude-api hillclimb`, the loop of changing an app and re-scoring it on a fixed eval, hold off on judging the model. Test the path first, for instance by writing a value and reading it back the way the eval does. That step is checking the wiring.